**Worked example: a $2,000 spend limit and the Google Cloud bill**

Suppose an organization on Claude Models on Google Cloud (Anthropic managed), the Anthropic-run Claude API reached through a Google Cloud project, sets its **Monthly spend limit** to $2,000 in the Claude Console. Late in the month a heavy job pushes spend past that figure.

*Which price counts?* Spend is tallied toward the limit at list prices, before discounts. If the organization has a discount, the limit is reached at $2,000 of list-price usage, even though the discounted amount is lower.

*When do requests stop?* At a limit the organization set, requests return the spend limit error. The cutoff can lag, however, because recent usage may need a few hours to be counted. Say another $150 of list-price usage succeeds in that interval. The organization pays for it as well. The same lag applies to the monthly spend cap of a usage tier.

*How is it charged?* Anthropic meters the usage and reports it to Google Cloud in Claude Consumption Units at $0.01 USD apiece. At that rate, $1 is 100 units and a $150 charge is 15,000 units. Billing goes through Google Cloud Marketplace, the charges land on the Google Cloud bill, and Anthropic issues no invoice of its own.

*Where can the team examine the overrun?* The **Usage** and **Cost** pages in the Claude Console display the data. For a scripted report, the Usage and Cost Analytics API (beta) can be queried; among the three predefined IAM roles, only `roles/claude.admin` allows those calls.